# Worked Example: Two Kinds of Credit in One Claude Console Organization

Priya subscribes to Claude Max. Like the Ultra and Team plans, Max includes monthly credits for the Claude API. She claims them by linking her Claude Console organization to her plan. The organization also holds prepaid usage credits that she purchased earlier, which are applied to usage at Anthropic's current pricing.

**She runs a script that calls the Claude API.** For usage they cover, monthly API credits are spent ahead of purchased credits. Her script draws on the monthly credits first.

**She uses Claude Code through her Console account.** Monthly API credits are not valid in Claude Code. Her purchased credits are, since they cover API access, playground usage and Claude Code.

**She wants extra usage in the Claude apps.** The monthly API credits cannot be used in the Claude apps, and that exclusion includes extra usage.

**She uses Claude in a third-party app that bills through linked billing.** The monthly API credits cannot pay for that either.

**The billing cycle ends with monthly credits left over.** The unused portion expires at that point.

**She wonders how long the purchased credits last.** Under Anthropic's Credit Terms they expire one year from the date she bought them, and the date cannot be extended. She cannot return them for a refund, because every credit purchase is non-refundable. Once expired, they appear in the Invoice history on the Console's Billing page.

| | Monthly API credits | Purchased credits |
|---|---|---|
| Origin | Max, Ultra or Team plan | Bought in the Console |
| Work in Claude Code | No | Yes |
| Expire | End of each billing cycle | One year after purchase |